**New to the Compliance API here. Which event shows that we signed the BAA and turned on HIPAA ourselves?**

Look for the activity type `org_hipaa_self_serve_enabled` in the feed returned by `GET /v1/compliance/activities`. It records that a primary owner accepted the Business Associate Agreement (BAA) and enabled the HIPAA configuration for the organization through the self-serve flow. One activity therefore covers both steps, the acceptance and the enablement, and the role involved is a primary owner. To retrieve only that type, use the `activity_types[]` filter:

```
GET /v1/compliance/activities?activity_types[]=org_hipaa_self_serve_enabled
```

A page can contain fewer than `limit` activities while `has_more` is `true`, so keep paging until `has_more` is `false`.